Marisol administers Claude for a regional retailer. She chose the company's cloud provider for Claude Code centrally, in the Enterprise Admin Console, and then asked the network team to allow only that provider's addresses. She reasoned that model traffic goes to the provider anyway.

That list is too short. With Amazon Bedrock, Google Cloud's Agent Platform, Microsoft Foundry, or a signed-in Claude apps gateway session, Claude Code does send model traffic to the provider or gateway. However, when the provider or gateway is set in the Enterprise Admin Console, developers who sign in to the organization also need access to certain Anthropic hosts.

Marisol's firewall request should cover both groups: the provider or gateway itself, and the Anthropic hosts required for developers who sign in to her organization.